**Why does an MCP tunnel need a CA certificate from me at all? Surely the tunnel token is enough.**

The token alone won't do it. Your stack dials in with the token, but Anthropic also verifies the inner TLS connection to your proxy, and it checks that connection against the CA (certificate authority) certificates registered on the tunnel.

Without an active certificate, two things happen. The tunnel cannot accept connections, and it stays out of the agent MCP server picker in the Claude Console until one is registered. With programmatic access, your stack generates and registers the CA certificate automatically. In the manual flow, you add it yourself under **Certificates** on the tunnel's detail page. This applies to MCP tunnels on Claude Platform, currently in research preview.